A podcast production company is tidying its infrastructure repository. One developer proposes destroying the resource for the editors' Slack channel and recreating it later in a cleaner module, assuming the conversation history Claude has built up will be waiting.

That assumption is wrong for Claude Tag (beta, Claude Enterprise organizations only). Destroying the Terraform resource `anthropic_beta_claude_tag_slack_channel` removes the channel from Claude Tag, along with its sessions and memory. The removal can't be undone.

Three actions destroy the resource: running `terraform destroy`, deleting the resource block, and changing the `slack` argument that holds Slack's workspace and channel IDs. Destruction suits a channel that the team is truly finished with. For a cleanup where the channel should survive, the developer can use a `removed` block, or run `terraform state rm` before deleting the resource block, so Terraform stops managing the channel and leaves it in place.